**Our users sometimes pause for half an hour. How long does Claude keep a message thread around, and can I set the expiry?**

You can't set it. Message threads, the beta Messages API feature that holds a conversation on the server, are best-effort and short-lived. The API chooses how long to keep the thread each time it stores a response.

Plan on expiry 5 minutes after the last response the API stored. The API might pick a longer time, up to 1 hour at most, and that choice can vary between responses, so don't depend on it. A thread might also end before the 5 minutes are up. After a half-hour pause, be prepared to resend the full conversation in a new create request.